Linked billing has requirements on both sides. This Claude Platform OAuth feature (beta) lets customers pay for a product's Claude usage through their own Claude organization. The developer needs two things: an OAuth app, which is the product's registration with Anthropic, and an identity provider that issues tokens to the product's back end. Each customer needs a Claude organization that pays Anthropic directly.